Hospital-supply distributors run warehouse software around the clock, and one such company's site reliability lead noticed that engineers fixing a broken picking system kept hitting their Claude Enterprise spending ceiling mid-repair. Her stopgap was to give the whole on-call rota permanently high ceilings.

The Spend Limits API, available to Claude Enterprise organizations only and not to Claude Console organizations, supports a narrower pattern. A spend limit is the cap on one member's spend. Raise it for the responder when the incident opens with `POST /v1/organizations/spend_limits`, then roll it back once the incident closes.

The raise should not be self-service. Tie it to the incident management system: for instance, accept it only when the caller supplies a live incident ID and the member is assigned to that incident. Writes need an Enterprise Admin API key with the `write:spend_limits` scope; reads need `read:spend_limits`.